`CLAUDE_CODE_API_KEY_HELPER_TTL_MS` sets how long Claude Code caches the output of an `apiKeyHelper`, the command that fetches a credential for an organization's LLM gateway proxy. The value is in milliseconds. By default the cache lifetime is five minutes, and Claude Code re-runs the helper after the lifetime elapses. For 15 minutes, set:

```bash
CLAUDE_CODE_API_KEY_HELPER_TTL_MS=900000
```